*How many people at Section actually use Claude? Any numbers on whether it helped?*

Anthropic's case study on Section gives two headline figures. At the time, 82% of Section's team members used Claude, set against a 5% benchmark for the overall workforce. On productivity, 50% of the team achieved gains of at least 10%. The second figure is easy to misread: it means half of the team improved by ten percent or more, and the 50% refers to the share of people. Section is an AI workforce transformation company, and these numbers describe its own staff, a team of 25 people.